Lena, an infrastructure engineer, adds one line to her gateway's policy to stop the model provider from vetting Claude's actions in Claude Desktop. Now the gateway refuses to start.

Her company runs a Claude apps gateway, the gateway server included with Claude Code, and the line she added was `inferenceGatewayAutoModeServerChecks`. With this kind of gateway, the **Server-side Auto mode checks** setting can't be turned off. The devices that it configures follow the default, so their sessions ask for the provider's review of Auto mode actions.

The fix is to leave the key out. A Claude apps gateway doesn't start if a `desktop` block holds `inferenceGatewayAutoModeServerChecks`, so Lena deletes it from the block. Moving the key to the laptops won't help either, because a copy in a device's managed profile has no effect.